**Finding past Claude invoices in your inbox**

Past invoices for a Claude Pro, Max, or Ultra web subscription can be found by email as well as in Claude. All of them go out automatically to the billing email address, so that mailbox is the one to check. Receipts for plans bought through Claude for iOS or Claude for Android are managed in the Apple App Store or Google Play account. For a web subscription, type the subject line into the inbox search: "Your receipt from Anthropic."